**Worked example: EFS buckets for US and EU traffic on Google Cloud**

A company approved as an Enterprise Frontier Safeguards (EFS, beta) platform serves Claude models on Google Cloud (Google managed) to its end customers through the US and EU multi-region endpoints. In EFS, a region means a group of endpoints, and each region in use needs a dedicated bucket at a set location: `us` in `us-west3`, `eu` in `europe-west4`, and `global` in `us-east4`. This company needs two.

The engineer unpacks the Terraform module that the Anthropic account team sent on approval, checks the files as `module/cms-setup/README.md` explains, and enables the required services in the bucket project:

```bash
mkdir module && tar -xf download.tar -C module

gcloud services enable \
  storage.googleapis.com cloudkms.googleapis.com iam.googleapis.com \
  --project=BUCKET_PROJECT_ID
```

She picks names carefully: each must be globally unique, and neither name nor location is editable afterward. She copies the organization ID from the Console's organization settings and saves `main.tf` beside the `module` folder:

```hcl
module "anthropic_cms" {
  source           = "./module/cms-setup"
  project_id       = "BUCKET_PROJECT_ID"
  anthropic_org_id = "YOUR_ANTHROPIC_ORGANIZATION_ID"
  contents         = "records_transcripts_cases"

  buckets = {
    us = {
      name           = "YOUR_BUCKET_US"
      location       = "us-west3"
      endpoint_group = "us"
    }
    eu = {
      name           = "YOUR_BUCKET_EU"
      location       = "europe-west4"
      endpoint_group = "eu"
    }
  }
}

output "anthropic_enrollment" { value = module.anthropic_cms.enrollment }
```

Four commands then create the buckets. The plan is saved to `efs.plan`, and that file is what gets applied:

```bash
gcloud auth application-default login
terraform init
terraform plan -out=efs.plan
terraform apply efs.plan
```